An invoice-reading tool sends scanned pages to Claude and connects to an MCP server. After Anthropic flags one exchange, the developer fetches it, hoping to replay the request byte for byte. A scan has become a placeholder, the server token is gone, and a link ends at its domain.

Nothing is broken. In the beta Safety Cases API, which serves the flagged messages that a Safety Case lists, `details.content` holds the stored `request` and `response`, and Anthropic alters them in four ways:

- Some URLs are cut down to their host.
- MCP server tokens are redacted.
- Thinking blocks are removed.
- An image or a document can be replaced with resized images or a placeholder.

The result suits investigation, but it isn't an exact copy for replay. Code that reads it must also handle a `response` of `null`, which means that no response was stored.